**Our network team won't change the proxy. Is there a device-side workaround for `CRYPT_E_NO_REVOCATION_CHECK (0x80092012)`, and will it let revoked certificates through?**

There is, and it doesn't accept certificates that Windows finds revoked. The error means git on Windows couldn't check revocation while Claude Desktop on 3P loaded a git plugin marketplace. On each device, open a terminal as an administrator and run:

```powershell
git config --system http.https://github.com/.sslBackend schannel
git config --system http.https://github.com/.schannelCheckRevoke best-effort
```

Git then clones from that server rather than stopping at the error, and its connections to other servers stay as they were. If your entry uses `"source": "git"`, swap `https://github.com/` for `https://`, the host name and any port from the entry's `url`, and a closing slash.